**Q: Turned on context editing in our Claude API agent. Context got smaller, spend went up. Bug?**

Probably not. Context editing, which clears old tool uses or thinking from the conversation, is a context-window tool rather than a way to save money. Every clearing pass rewrites the cached conversation, and that works against prompt caching. In the run Anthropic measured for the platform documentation, context editing cost more than it saved, so a higher bill is consistent with published results.

Keep it if your agent needs room in the context window, because that is its purpose. In that case, make clears infrequent and large rather than running one on every turn. If lower spend was the only goal, context editing is the wrong lever.